Consumption tiers, as recommended in the Claude Enterprise consumption guide, sort usage by role type into light, standard and power. The guide advises defining them before rollout so that spend caps, the limits on member usage, are assigned and adjusted consistently. Surfaces differ in how much they draw: chat is the lighter one, while Claude Code and Cowork consume more per session. An organization can lean on this structure instead of inventing its own.